Attendees of the Claude Agent SDK workshop (anthropics/agent-sdk-workshop, Python) never write code during a breakout, the session where they assemble an agent from pre-built parts. They pick from lists and write prompts. Whoever authors a new breakout gives them a starting point with three settings: the tool categories in `TOOL_CATEGORIES`, the sub-agents in `SUBAGENTS`, and the prompt in `SYSTEM_PROMPT`. All three are set in one file inside the breakout's directory under `02-breakouts/`, and that file is `config.py`.